# Code review: session organizing helpers on the Claude Agent SDK (Python)

A teammate submitted these helpers for an app on `claude-agent-sdk` v0.1.51 or later, where each session is a transcript file on disk.

```python
def header(sid, directory):
    return [s for s in list_sessions(directory=directory) if s.session_id == sid][0].summary

def label(sid, directory):
    tag_session(sid, ["review", "urgent"], directory=directory)

def delete(transcript_path):
    os.remove(transcript_path)

def rename(sid, title, directory, already_named):
    if already_named:
        raise ValueError("cannot rename twice")
    rename_session(sid, title, directory=directory)
```

**`header`:** The app already has the ID, so listing everything is wasted work. `get_session_info()` is the cheaper call for a single session.

**`label`:** A tag is one string, never a list. Encode status and category together as `"review:urgent"` and parse the value on read, or keep richer state in our database keyed on `session_id`. We also need an untag helper, which passes `None`.

**`delete`:** Removing the file loses the conversation. Tag the session `"__hidden"` so that it can be recovered, and skip that tag in our own list view.

**`rename`:** Drop the guard. `rename_session()` appends an entry and never rewrites the file, so it is cheap and idempotent, and the newer title wins.

```python
from claude_agent_sdk import get_session_info, list_sessions, rename_session, tag_session

def header(sid, directory):
    return get_session_info(sid, directory=directory).summary

def label(sid, directory):
    tag_session(sid, "review:urgent", directory=directory)

def untag(sid, directory):
    tag_session(sid, None, directory=directory)

def delete(sid, directory):
    tag_session(sid, "__hidden", directory=directory)

def rename(sid, title, directory):
    rename_session(sid, title, directory=directory)

def visible(directory):
    return [s for s in list_sessions(directory=directory) if s.tag != "__hidden"]
```